# From IAM role to URL: the Activity Feed on Claude Models on Google Cloud

This walkthrough applies to Claude Models on Google Cloud (Anthropic managed) organizations that want to read the Compliance API's Activity Feed.

1. **Hold the role.** The person enabling the API needs the `roles/claude.admin` IAM role.
2. **Enter through Google Cloud.** Open the Claude Console from the Google Cloud console.
3. **Flip the toggle.** On the Compliance page, `platform.claude.com/data-controls/compliance`, turn on **Compliance API**. Enabling the API is what starts activity recording for the organization. Enablement has a second effect, transcript capture for local sessions on users' machines, but that one applies to Claude Enterprise organizations.
4. **Create no key.** Neither a Compliance Access Key nor an Admin API key is part of this path.
5. **Build the address.** Take the base URL without the workspace and append the feed path. In this shell line, the variable is a placeholder for your own base URL:

```bash
FEED_URL="${BASE_URL_WITHOUT_WORKSPACE}/v1/compliance/activities"
```

6. **Authenticate.** Send requests to that URL with Google Cloud credentials.

Step 6 is where a script borrowed from another team may need changing, since the credential that reads the Activity Feed depends on the kind of organization. A script from a Claude Enterprise organization would carry a Compliance Access Key, and one from a standalone Claude Console organization on the Claude API would carry a Console Admin API key. On Claude Platform on AWS, the caller uses AWS credentials and its principal needs the `ListComplianceActivities` IAM action. Google Cloud credentials take the place of all three here.